A maintenance engineer inherits a yoga studio's live-class website. The code that draws each student's camera feed was written some time ago, and before extending it he wants to know whether the method it relies on is still the right one.

If that code calls `renderVideo()`, it is not. The video-rendering guide in the Zoom plugin, a partner-built Claude plugin in Anthropic's `knowledge-work-plugins` repository, sets a critical rule for the Zoom Video SDK for Web: "NEVER use `renderVideo()` - it's deprecated. Always use `attachVideo()`."

The reason given is deprecation. The replacement takes a user ID and a quality level and returns an element for the page:

```javascript
const element = await stream.attachVideo(userId, VideoQuality.Video_360P);
container.appendChild(element);
```

Here `stream` is the media stream from `client.getMediaStream()`, and `container` is the DOM node that holds that student's picture. He should move every rendering call to this form.